The probe-sdk skill in the Zoom plugin for Claude advises recalibrating readiness policy thresholds on two occasions. One is any upgrade of the Zoom Probe SDK, and the other is any change to the browser support baseline. The thresholds in question are the ones defined for the `allow`, `warn` and `block` signals across network, audio and video outcomes.